**One entry blocks many spellings of a GitHub repository**

A user cannot get around a Claude Code marketplace block on a `github.com` repository by switching from `https://` to `git@`, adding `.git` or a trailing slash, or using a `git` URL in place of a `github` source (or the reverse). Picking another ref or path also fails when the entry omits `ref` and `path`, and changing the capitalization of the owner fails against an `owner/*` entry. This wide matching belongs to the managed setting `blockedMarketplaces`; the `strictKnownMarketplaces` allowlist is narrower.

```json
{
  "blockedMarketplaces": [
    { "source": "github", "repo": "untrusted-org/*" }
  ]
}
```